The standalone Claude Science desktop app has closed, and Claude Science now runs inside Claude, at claude.ai/science. Access to the standalone app ended on December 16, 2026, and on January 8, 2027 for Enterprise. Those end dates applied to everyone, including people for whom Claude Science in Claude wasn't available yet. Claude Science itself continues in Claude, and work saved in the old app can be added to a Claude account at claude.ai/move-claude-science.